**Either-or input at the root of a tool schema**

*My lookup tool takes an ID or an email, so the schema's root is a `oneOf` with two shapes. Will the agent accept it?*

Not with `oneOf` at the root. Claude Managed Agents (beta) rejects a custom tool whose `input_schema` has `oneOf`, `anyOf`, or `allOf` at the top level. One way around it is a single object holding both properties:

```json
{
  "type": "object",
  "title": "Lookup",
  "properties": {
    "id": { "type": "string", "description": "Give this or email" },
    "email": { "type": "string", "description": "Give this or id" }
  },
  "additionalProperties": false
}
```

`title` and `additionalProperties` can stay, because the API accepts the JSON Schema keywords that MCP servers commonly emit. Reference keywords such as `$ref` are rejected in every position.